# How to iterate on a Claude Code plugin marketplace on your own machine

This procedure assumes a plugin marketplace named `my-marketplace`: a directory with a `.claude-plugin/marketplace.json` file that lists plugins. You added it to Claude Code from the local directory, and its plugin entry uses the relative-path `source` `"./plugins/my-first-plugin"`.

**1. Validate after each edit.** Run this in your shell every time you change the marketplace:

```bash
claude plugin validate ./my-marketplace
```

**2. Install the plugin yourself.** Validation finds one set of problems and installation finds another, so install from the marketplace before anyone else sees it. The install id has the form `<entry-name>@<marketplace>`:

```bash
claude plugin install my-first-plugin@my-marketplace
```

**3. Edit the plugin in place.** With a locally added marketplace and a relative-path `source`, Claude Code reads the plugin's files straight from `my-marketplace/plugins/`. Leave the plugin's `version` as it is, since no change is needed.

**4. Pick up the edit.** Run `/reload-plugins` inside a running session, or start a new session. Either one applies your changes.

**5. Reset when you want a clean start.** One shell command removes the marketplace:

```bash
claude plugin marketplace remove my-marketplace
```

The same command uninstalls the plugins that came from that marketplace, so you add the marketplace and install them again for the next test.

**6. Move on to hosting.** When a plugin installs from the marketplace on your own machine, push the marketplace directory to a git host so that other people can reach it.